`setup.sh` is a file in the `examples/gateway/gcp` directory of the anthropics/claude-code repository. It scripts the walkthrough for deploying Claude Gateway on Google Cloud from end to end, and it does so via `gcloud`. The walkthrough itself is published at https://code.claude.com/docs/en/claude-apps-gateway-on-gcp. Like the other files in that directory, the script is a working example to adapt to one's own environment, not a supported production deployment.